**Q: Love having Claude in Slack, but it botched a channel summary and I'd like to tell the people who make it. Can I do that without leaving Slack?**

Yes. In Claude Tag, `@Claude !feedback` opens a form in Slack that sends feedback on Claude Tag to the team that builds it. A note on what the report includes comes along with the form.

You can start writing in the command itself:

```text
@Claude !feedback the channel summary skipped the pinned thread
```

Claude carries the words after `!feedback` into the form as a starting draft, and you can edit them before submitting. The command doesn't work in a Slack Connect channel (one shared with another company), and available commands can differ by workspace; `@Claude !help` lists yours.